**Blocking members without a Claude account from both DMs and channels in Slack**

One change removes Claude from Slack members who lack a Claude account in your organization on two surfaces at once: their one-to-one DMs stop billing to the organization, and they lose Claude in channels too. On the Team plan, Slack Connect channels don't always require sign-in even so. An Owner makes the change by opening **Claude's access > Channels > Slack**, choosing the **Advanced** tab, and turning on Claude Tag's restriction toggle under **Access**, labeled **Restrict to your organization** on Team and **Restrict to roles with Claude Tag access** on Enterprise.